**No exception when every fallback model refuses**

Code that waits for an exception will miss the case in which a Claude Fable 5 turn and all of its client-side fallbacks are refused. The caller receives the original refusal instead, so the thing to check is `stop_reason: "refusal"`. Before reaching that point, each model in the fallback list is tried in order. This chain behavior belongs to the refusal-fallback middleware in the Anthropic SDKs, named `BetaRefusalFallbackMiddleware` in Python.